**Choosing which previews a session stream sends**

A client of the Claude API's beta Managed Agents event stream can preview an agent's response, the start of its extended thinking, or both. Fragments of a response arrive as `content_delta` pieces when `agent.message` is requested. Requesting `agent.thinking` yields just a start signal that extended thinking has begun, which ends when the `agent.thinking` event arrives. A type left out of the request gets no preview. The choice is made through the repeatable `event_deltas[]` parameter, here set for thinking alone:

```
GET /v1/sessions/{session_id}/events/stream?event_deltas[]=agent.thinking
```